On-call engineers for a parking-app chatbot keep a wiki table of which workspaces send monitoring data where, and it is always stale. One of them wants a read-only script that rebuilds the table from the live configuration.

On Claude Platform on AWS, these export targets are telemetry destinations, and three IAM actions read them. `ListAccountTelemetryDestinations` authorizes `GET /v1/organizations/telemetry_destinations`. `GetAccountTelemetryDestination` authorizes `GET /v1/organizations/telemetry_destinations/{id}` for a single destination. `ListAccountTelemetryDestinationWorkspaces` authorizes `GET /v1/organizations/telemetry_destinations/{id}/workspaces`. All three are account-scoped, so a workspace ARN has no effect on them and the resource is the wildcard:

```json
{
  "Effect": "Allow",
  "Action": [
    "aws-external-anthropic:ListAccountTelemetryDestinations",
    "aws-external-anthropic:GetAccountTelemetryDestination",
    "aws-external-anthropic:ListAccountTelemetryDestinationWorkspaces"
  ],
  "Resource": "*"
}
```

The script lists destinations, then fetches each one and its workspaces by `{id}`.